**Q: I asked Claude to plan a trip and clickable choices appeared under the chat. What are those?**

Those are interactive inputs. When Claude wants more information before responding, it may offer options to click or tap instead of asking you to type. They appear at the bottom of the chat and can be multiple choice questions, multi-select options or a ranking interface.

For trip planning, Claude might have you select a budget range, choose the activities that interest you from a list, and rank priorities such as cost, comfort and location. You won't see them every time, because availability may vary with the type of question and the information available. Typing your reply remains an option.